**Q: I bought a Claude gift earlier and picked the link option, but my nephew says no email ever showed up. Wasn't it supposed to be sent to him automatically?**

Sending the gift to the recipient's inbox was the other option, email delivery. With the shareable link option for a Claude gift subscription, the link went to you, the purchaser, and you could share it however you liked: written in a card, sent in a text message, or given in person. Your nephew needs you to pass the link along. This applies to gifts bought while purchasing was still available, and the gift expires 365 days after you bought it.